**I've seen people start their Claude Code messages with a slash or an exclamation mark. What do those do? I mostly want to run a terminal command and have Claude look at the result.**

The exclamation mark is the one you want. A `!` at the start of the prompt enters shell mode: Claude Code runs your command directly, adds its output to the session, and has Claude respond to it. That saves copying output over from another window.

A `/` at the start serves a different purpose. It invokes a Claude Code command, such as `/theme` or `/tui`, or a skill. In both cases the character has to be at the start of the prompt.